**Which setting controls the console on your server?**

An operator who finds a self-hosted Claude Managed Agents server serving its console without having asked for it is seeing the default behavior. One setting determines whether the console is served, and it holds `true` unless the operator changes it. Its environment variable is `CMA_CONSOLE__SERVE`, and its key in the server's settings is `console.serve`.